**`BetaComputerDoubleClickInput` (Claude beta Messages API)**

`BetaComputerDoubleClickInput` is the input for the `double_click` tool of the computer toolset in the Claude beta Messages API. The tool double-clicks the left mouse button at the specified (x, y) pixel coordinate. If `coordinate` is omitted, the double-click happens at the current cursor position instead. The object fills the `input` field of the tool use block.

```
BetaComputerDoubleClickToolUseBlock
  type: "tool_use"
  input: BetaComputerDoubleClickInput
  name: "double_click"
  toolset_name: "computer"
```